**Q: Lovable's co-founder singled out design and autonomy when talking about Claude Opus 4.6. Do I have that right?**

You do. Fabian Hedin, co-founder of Lovable, gave his assessment in Anthropic's February 9, 2026 article about customers who tested the model before its public launch. He called Claude Opus 4.6 "an uplift in design quality." Hedin then tied the model's independence to his company's priorities: "It's more autonomous, which is core to Lovable's values. People should be creating things that matter, not micromanaging AI." Lovable's early access testing had included design benchmarks and complex task evals, along with engineers building apps with the model.